**Oops, I queued a message in Claude Code with a typo and another I don't want at all. Can I edit or cancel them before Claude sees them?**

Yes. With the cursor on the first line of the input box, press `Up`. Claude Code pulls the queued messages and commands out of the queue and places them in the box, one per line, above anything you were typing. Fix the typo, delete the unwanted line, and press `Enter`; the text is queued again as a single entry. To discard everything, clear the box.

Queued `!` shell commands are an exception: they come back only when the box is empty and nothing else is queued.